Midway through a negotiation, account executive Liam quotes from a review memo that legal emailed last week. Opposing counsel has since sent v4, so the memo is stale, and three versions of it are circulating.

The lawyer on the deal can ask Claude Cowork to publish the clause table as an artifact, which gives the deal team one link:

```
Publish that clause table as an artifact for the deal team. Re-run it against whatever the latest counterparty draft is in this folder, and keep a short "what changed since last turn" note at the top.
```

To refresh the table after a new draft lands in the folder, she re-runs the review skill or schedules it. The note at the top shows Liam what moved since the previous round.